**Claude Mythos 5.2 on Google Cloud: yes or no? Same question for other clouds.**

Yes for Google, through Claude Models on Google Cloud (Anthropic managed). It also runs on the Claude API. In both places your organization has to be verified through one of Anthropic's verification programs.

For any other platform, check the Claude Mythos 5.2 docs page before you commit to a design. Be especially careful with Claude Platform on AWS: the docs do not list Claude Mythos 5.2 (`claude-mythos-5-2`) for it, and stepping back one version will not help, since Claude Mythos 5.1 is not offered on Claude Platform on AWS.